**When a Claude Code model alias gives an earlier version**

A model alias in Claude Code, such as `opus` or `sonnet`, has a listed version for each provider, but it can resolve to an earlier one in these cases:

- On Amazon Bedrock, you use Mantle, or your region keeps an older version.
- Your organization hasn't allowed the listed version.
- You saved the `opus` alias and have fast mode turned on.

Run `/status` in the session to see which model you actually have.